The inventory-planner skill in Anthropic's Small Business plugin tells Claude to offer a recurring calendar block for the restock review when Google Calendar is connected. The block is weekly or biweekly, depending on lead times. Claude offers it once and does not ask again if the owner declines. The skill reasons that restocking works far better as a rhythm than as an emergency: an owner who looks at the buy list every Tuesday for twenty minutes rarely stocks out.